An indie developer is filling in the acknowledgements screen of a watchOS 27 trivia game. Each library gets a line with its name and its terms, and the entry for the Swift code that connects the game to Claude is still blank.

That library is Claude for Foundation Models, Anthropic's beta package that lets an app drive Claude through `LanguageModelSession` in Apple's Foundation Models framework. Its license is Apache 2.0, so the line reads "ClaudeForFoundationModels, Apache 2.0". The code is published at https://github.com/anthropics/ClaudeForFoundationModels.

The license applies to the package, and calling Claude is a separate matter. Usage is billed to the developer's Anthropic account at standard API pricing, so the organization needs an available credit balance or an active billing method. During the beta period the project welcomes bug reports through GitHub issues but does not accept external pull requests.